A developer on the mobile team at a surf-forecast company wants to point Claude's telemetry at a new place. The admin scoped the grant to that team's workspace ARN to keep it narrow, and the setup call is refused.

On Claude Platform on AWS, creating a telemetry destination with `POST /v1/organizations/telemetry_destinations` needs the IAM action `CreateAccountTelemetryDestination`. Changing one with `POST /v1/organizations/telemetry_destinations/{id}` needs `UpdateAccountTelemetryDestination`. Both are account-scoped, so a workspace ARN on them has no effect, and the policy statement must use `Resource: "*"`.

The admin should think before making that edit. A destination can export telemetry from every workspace in the organization, in every region, not only the mobile team's. These two actions belong only with principals trusted with all of that telemetry, which may mean a platform owner performs the setup instead.